# Letting a scheduled task reuse a command, path, or website

A scheduled task in Claude Desktop on third-party (3P) may need the same shell command, file path, or website at every run. Because each run is a new session, a single-run approval won't help the next one. The user can instead give an answer that persists without any time limit, known as a lasting approval for built-in tools. The built-in browser handles private-network sites under separate rules.